**Business cards sold in batches of fifty**

An online print shop lets customers describe an order in an email, and Claude extracts the details. Cards ship only in multiples of 50, from 50 up to 5,000, so the developer plans to write those limits into the hand-written schema.

Structured outputs in the Claude API hold a response to a JSON schema and accept the types object, array, string, integer, number, boolean and null. Declaring the quantity as an integer works. The numerical constraints `minimum`, `maximum` and `multipleOf` are not supported, and neither are complex array constraints.

```json
{
  "type": "object",
  "properties": {
    "quantity": {"type": "integer"},
    "double_sided": {"type": "boolean"}
  },
  "required": ["quantity", "double_sided"],
  "additionalProperties": false
}
```

The shop's own code then tests the range and the batch size after parsing. If only a few quantities are sold, the supported `enum` keyword can list them directly.